**Can I override one of Claude Code's built-in MCP servers by passing the same name to `setMcpServers()`?**

No. In the TypeScript Agent SDK, if a `setMcpServers()` call names a built-in server that the Claude Code CLI started at startup, Claude Code drops that entry from your call. It reports the dropped entry in the `errors` field of the `McpSetServersResult` that the promise resolves to, where `errors` is a `Record<string, string>` alongside the `added` and `removed` arrays. If a server you passed seems to have been ignored, check `errors` and see whether its name matches one of the built-in servers that the CLI started.